Giving an agent's authenticated MCP tools access to stored OAuth credentials takes one extra argument in Python when a session is created in the Claude Managed Agents beta. The credentials sit in a vault, and the vault's ID is wrapped in a list even when there is just one. That list is passed as `vault_ids`, alongside the agent and environment IDs:

```python
client.beta.sessions.create(agent=agent.id, environment_id=environment.id, vault_ids=[vault.id])
```

Anthropic refreshes the tokens for the developer.